**What opening a Claude Code `install-plugin` link does**

A `vscode://anthropic.claude-code/install-plugin` link, handled by the Claude Code VS Code extension, triggers three things when opened. First, it launches VS Code, or focuses it if it is already running. Second, it opens the extension's chat panel. Third, it opens the plugins dialog on the scope choice for the plugin named in the link. The sequence stops there, because nothing installs until the person who opened the link picks a scope.